**Questions and answers: "can you code?" versus "can you put the problem into words?"**

**Where does this pair of questions come from?**
Both appear in the description of a Code with Claude session by Jun Tsuji on the democratization of software development. The description uses them to mark an older and a newer limit on who can build software.

**Which question is said to matter now?**
The second one. According to the session description, building software has a lower barrier than it once did, and the real constraint has moved away from "can you code?" toward "can you put the problem into words?"

**Is any figure given alongside the claim?**
One is. The description points to Built with Opus, a global hackathon, and states that four of the top five winners there weren't professional developers.

**Did the session rest on the hackathon alone?**
No. Tsuji's session also drew on the adoption of AI inside companies, which the description says is happening in two directions, top-down and bottom-up.

**What did the session have to do with Japan?**
It was billed as covering what the lowered barrier, and the move from coding to describing problems, means for Japan. It was also billed as explaining how people can get more involved in the Japanese Claude Community.

**When in the program was it scheduled?**
Jun Tsuji's session was listed as the close of Day 1 of the Code with Claude event.